`Content-Length: 0` appears in the example requests for the Claude API's beta Archive a Credential endpoint on `api.anthropic.com` and on Google Cloud (Anthropic managed). It declares an empty body, which matches the fact that none of the endpoint's examples send one. The Claude Platform on AWS example also has no body, but it leaves this header out. The vault and credential IDs are carried in the path `/v1/vaults/{vault_id}/credentials/{credential_id}/archive`.

```bash
-X POST \
-H 'Content-Length: 0' \
```